**Reconciling a streamed preview with the final message**

After streaming preview fragments of an agent's reply, an app must line them up with the finished text. The Chat SDK × Claude Managed Agents quickstart in anthropics/claude-quickstarts says a preview always matches the start of the final text verbatim, so it sends only the remainder, `final.slice(sent.length)`, and ends. Previews are best-effort and are never persisted. When a model request errors and no final message follows, the open preview is closed on `span.model_request_end`. The authoritative version in this design is the buffered `agent.message` event.